Two contributors compare notes about missing commits. Sana pushed her work yesterday, and today's bug check ignored it. Ben works in a fork and saw commits skipped too. Neither uses Graphite or git-town stacks.

Both ran Claude Code's `/code-review` with no target, where the model and effort level affect the baseline. Sana was on Claude Opus 5 at `high` effort. On that model at `medium` or `high`, outside a detected stack, the review compares against the branch's upstream, so it skips commits already pushed there.

Ben was on a different model. On any other model or effort level, in a fork with a remote named `upstream`, Claude Code v2.1.359 or later can compare against that remote to skip commits already there.

Either of them can cover the whole branch with a target such as `/code-review main...my-feature`.